**A skipped pre-draft gate is recorded in the draft**

Skipping the checks on privilege, waiver, admission risk and FRE 408 posture before a demand letter is drafted leaves a written trace. Claude is instructed to state in the draft file both that the pre-draft gate was skipped and the reason for skipping it. That note is required even when the user passes the `--skip-gate` flag. The requirement is part of `/demand-draft` in the litigation-legal plugin of Anthropic's claude-for-legal repository, a skill that names bypassing the gate as something it does not do.